Event ID deduplication ties together the two inputs needed to rejoin an existing Claude Managed Agents session (beta) with nothing lost: a new stream and the event history. The application opens the stream first, so live events buffer while it lists the full history and records the IDs found there. It then tails the stream and skips any event that the history already returned. In a session that uses async tools, the application must also answer the calls in the history that are still waiting for its answer.